**One more screen after the test passes**

Amara, the organization Owner at a furniture retailer, has just connected her inventory proxy to Claude. The dialog now asks about grouping it with other access, and she isn't sure whether to continue.

This is the bundle step of Claude Tag's **Connect a gateway** dialog. A gateway applies wherever its access bundles apply, so the bundle decides where Claude can use it. Amara can pick an existing bundle from the **Access bundle** list. To make a new one, she clicks **New bundle** if the dialog shows it, enters a **Bundle name**, and clicks **Create bundle**. Either way she then clicks **Add to bundle**.

That click creates a connection in the bundle, with the gateway's host as its allowed website. If she would rather decide later, **Not now** finishes the registration without a bundle.